An incident's pinned post in Slack changes hands in sequence. The init-time pin comes first. It gives way to the investigation's status message as soon as an investigation begins, and that message gives way to the postmortem's pinned post when the incident closes with one. The status message holds the role of the incident's one live pin during the investigation, under the rules of claude-tag-oncall, the oncall plugin for @Claude Tag.